**Q: Where on the web does competitive-brief look for information? I heard it even checks hiring ads.**

You heard correctly. The competitive-brief skill in Anthropic's product-management plugin lists job postings as a web research target because they signal a competitor's strategic direction. The full list it gives Claude for web search has seven items:

- Product pages and feature lists
- Pricing pages and packaging
- Recent product launches, blog posts and changelogs
- Press coverage and analyst reports
- Customer reviews and ratings, with G2, Capterra and TrustRadius named
- Job postings
- Social media and community discussions

This web research is part of the second step of the skill's workflow, coming after Claude scopes the analysis with you and before it writes the brief.